Elena maintains an open-source library and leaves Claude keeping an eye on her GitHub pull requests while she works on other things. She noticed that the checks would turn green and Claude would stay silent for a couple of minutes, so she took to typing "checks passed" herself.

Her setup is a cloud session in Claude Code on the web that watches a GitHub pull request. The lag she saw was real: it could take up to three minutes for Claude to hear that the checks had passed. With Claude Code 2.1.359, released on January 5, 2027, Claude began usually hearing within seconds.

Elena can let the session watch the pull request and skip her manual message in most cases. The faster timing is what usually happens and is not guaranteed on every run, and the change concerned checks that have passed.